**Q: If we rework a part and it then passes inspection, it still doesn't count as good under first-pass yield in the Claude for Manufacturing OEE reference, right?**

Right. The reference, part of the daily-production-report skill, says a part reworked into conformance was not made right the first time, so first-pass yield excludes it from the good count. The quality component of OEE is:

```
Quality = good count / total count
```

Total count is good plus scrap plus rework, per the plant's own convention. The reference singles out rework as the ambiguous element of that count, and it has Claude state on every run which convention was used.